**`disableSkillShellExecution` in Claude Code**

`disableSkillShellExecution` is a Boolean Claude Code setting, unset by default, so inline shell can run. Set to `true`, it turns off inline shell execution for `` !`...` `` and ` ```! ` blocks in skills and custom commands from user, project, plugin, synced, or additional-directory sources. Each command is replaced with `[shell command execution disabled by policy]` instead of running. Bundled skills and skills deployed through managed settings are unaffected.

```json
{
  "disableSkillShellExecution": true
}
```